**Checking compatibility before approving a dependency**

Ingrid is the platform administrator for a regional bus company's internal software. A developer has asked to let a C# scheduling tool call Claude to draft driver notices, and Ingrid has to confirm that the library will work with the company's .NET setup before she signs off.

The library in question is the Anthropic SDK for C#, published on NuGet as `Anthropic` and official as of version 10. Its requirement is .NET Standard 2.0 or later. Ingrid's check is therefore whether the scheduling tool's target supports .NET Standard 2.0 or a newer version. If it does, the requirement is met, and the developer can add the SDK to reach the Claude API:

```bash
dotnet add package Anthropic
```